**Update Claude Code Managed Settings Configuration: a failed copy**

Update Claude Code Managed Settings Configuration, a beta Claude API endpoint for Claude Enterprise organizations, copies the organization settings into a new default when it switches to `rbac_groups` mode with no RBAC Group settings and no default settings. If the copy cannot be made, the request returns `400` and changes nothing. For organization settings that cannot be read, are over 1 MiB or are not valid, setting the default settings before the switch avoids the copy.